Who sent an approval is a question that the async Python loop for Claude Managed Agents custom tools never asks. Whichever confirmation the server processes first for a given call settles that call. Credential hygiene therefore matters: with an API key, a Claude API access token or a self-hosted worker's cloud credentials available, a script can send that deciding event for its own call, so none of them should be reachable from it. The event is `user.tool_confirmation`, and the pattern that reads it this way is the reference custom tool loop.